**Q: We're rolling out a feature and I want Claude Code to do some cleanup afterwards, just once. Everything I see about scheduling sounds recurring. Is there a run-once option?**

There is. A Claude Code cloud scheduled task (research preview, formerly a routine) can use a one-off schedule, which runs the task a single time at a specific timestamp. Opening a cleanup PR after a rollout finishes is a good fit. So are reminding yourself of something later in the week and starting follow-up work after an upstream change ships.

One-off runs are not exempt from limits: they count against the same hourly limit as other scheduled runs.